# Code review: updating a mod for Claude Code 2.1.333

The change under review is a Claude Code mod, a plugin extension that hooks events and makes `$` calls. It hooks these patterns:

```text
*
session.*
```

**Comment 1: the wildcards hear more than they did.** Claude Code 2.1.333 (November 30, 2026) added `session.state`, which reports busy, waiting or idle, and existing `*` and `session.*` hooks started hearing it. Please confirm both handlers cope with the event. Where only the current value is needed, `$.session.info()` carries `state`.

**Comment 2: `session.load` arrives too.** The same release added this event for `/resume`, `/clear`, `/branch` and `/rewind`, and both patterns above receive it. A mod can veto it, so check that neither handler does so by accident. If this mod should trigger such a change itself, `$.session.load` resumes, clears, branches or rewinds the conversation between turns.

**Comment 3: the origin tests need updating.** On a mod's own `$` calls, `next.origin` gained `pluginId`, plus `isOfficial` where it applies. Any mod test that compares that origin exactly needs the new fields.

**Comment 4: name the key event.** For the planned shortcut, add a hook that names `ui.key`, also new in 2.1.333. In the terminal, such a hook can pass on or take a key pressed at the prompt, in a pane or above the prompt, or swap it for an editing or moving action.